One model string can be shared across several deployments of Claude Fable 5.1. A team running the model on Microsoft Foundry, on Claude Platform on AWS and directly on the Claude API writes the same ID in all three places. Adding Claude Models on Google Cloud changes nothing, whether the offering is Google managed or Anthropic managed. The exception is Amazon Bedrock, whose IDs take a prefix. For the five platforms named here, the shared ID is:

```
claude-fable-5-1
```